**Asked by a new hire:** I spotted `browser_toolset_20260801` in our Claude Sonnet 5 config and have no idea what it does. Is it just another name for computer use?

**Answer:** It's a different tool. `browser_toolset_20260801` identifies the browser use tool, which is meant for tasks that happen inside webpages. Claude Sonnet 5 supports it in addition to computer use, which has its own identifiers: the `computer_toolset_20260801` toolset and the `computer_20251124` tool version. Seeing the browser toolset in your config suggests that the agent was built for work within webpages. If you need to tell the names apart quickly, the prefix helps: `browser_` marks browser use and `computer_` marks computer use.